Every tool in the Etherscan connector for Claude is read-only, according to the connector's marketplace listing. The tools retrieve public blockchain data from 60+ EVM chains. The listing names three things they never do: sign transactions, move funds or modify state. Claude can therefore use the connector to look up a balance or a transaction, but not to send one.